A newsletter-signup tester keeps missing buttons. Banners load late, the form slides down, and a click aimed at a position from a moment ago hits empty space. One tiny checkbox is hard to hit even when nothing moves.

For pages with a usable accessibility tree, the browser use tool on the Claude API (`browser_toolset_20260801`) offers a sturdier way to aim: element references. These are tags such as `[ref_4]` in `read_page` and `find` output, passed back as `{"type": "ref", "ref": "ref_4"}`. A reference survives the layout shifts and reflows that make pixel coordinates fragile, and it reaches controls that are hard to click with a pointer.

Claude uses both targeting styles and switches according to what the page exposes. The prompt and the executor's results steer the choice, so the developer asks for references in the prompt and returns tagged elements from page reads.